**How to adapt hooks and mods to Claude Code 2.1.335**

Hooks in Claude Code, Anthropic's agentic coding tool, respond to named events, and mods register hooks by calling `on()`. Release 2.1.335 gave authors of plugins and mods new events and fields, along with one restriction in cloud sessions. Work through these steps.

1. **Check hook paths before relying on cloud sessions.** Cloud sessions now load the plugins and mods found in a repository's `.claude/skills`. Search your hooks for `../`. A hook that uses it to reach out of its plugin's folder fails in a cloud session, and that failure can block shell commands.

2. **Move conditional registration into `session.start`.** A mod may now call `on()` from inside its `session.start` hook. This lets it register hooks based on a fetch or an MCP call, so the set of hooks can depend on what that call returns.

3. **Read the new fields on `session.stop`.** This mod event gained `source` and `via`, which say who sent the Stop and how it arrived.

4. **Handle interrupted turns.** The new `Interrupt` hook event fires when a turn is interrupted. It says which of three parties stopped the turn: a person, another session or the system.

Steps 3 and 4 involve two separate events. `session.stop` is a mod event that received extra fields, and `Interrupt` is a hook event that first appeared in 2.1.335.